Ravi maintains a bot for a catering company that totals supplier invoices. The vendor's API, which he cannot modify, returns every field of every invoice, although he needs only the sums, and his token counts are enormous.

The cause is traditional tool calling, where tool results pass through Claude's context window. In the Claude Cookbook tutorial of November 24, 2025, `claude-sonnet-4-6` had to ingest potentially 100+ expense records per employee, each carrying receipt URLs, approval chains and merchant information, just to sum totals and compare them with budget limits.

Programmatic Tool Calling (PTC) in the Claude API addresses this: Claude writes code that calls the tools in the code execution environment and removes irrelevant material before it reaches the context window. Ravi adds `allowed_callers` to the invoice tool, provided it is safe for repeated execution, and calls the beta messages API with `"advanced-tool-use-2025-11-20"` in `betas`.